**Questions about upgrading the Anthropic Go SDK**

*Which Claude API version do my Go requests use?*

All requests to the Claude API use some API version. With the Go SDK, it is the one that was current on the release of the SDK major version that your project depends on.

*How do I get onto a newer API version?*

Adopt a newer major version of the SDK. API version `2026-10-21`, for instance, arrives with SDK 2.0.0, and no earlier release of the Go SDK uses it.

*What do I install for version 2?*

The module path is `github.com/anthropics/anthropic-sdk-go/v2`, and the library requires Go 1.25 or later:

```bash
go get github.com/anthropics/anthropic-sdk-go/v2
```

```go
import (
	"github.com/anthropics/anthropic-sdk-go/v2" // imported as anthropic
)
```

*Is a minor release guaranteed not to break my build?*

No. The package generally follows Semantic Versioning (SemVer) conventions, and Anthropic treats backward compatibility as a serious matter, but two classes of incompatible change are allowed in minor versions. The first class covers library internals that are public in a technical sense yet are not meant or documented for outside use. The second covers changes that are expected to leave the vast majority of users unaffected in practice.

*Will a minor release switch my API version?*

The API version is tied to the major version. A project that moves between 2.x releases keeps sending requests with the API version that was current when major version 2 came out.

*Where do I report a problem after upgrading?*

Questions, bugs and suggestions go to the issue tracker at `https://github.com/anthropics/anthropic-sdk-go/issues`.